**Q: A coworker told me Claude Managed Agents only runs on the newest Opus. We'd like a Haiku or Sonnet model for some of our agents. Is he right?**

He's mistaken. Claude Managed Agents, a beta feature, supports 20 models, and the same list applies to session threads (the separate thread each agent gets in a multiagent session). By family:

- **Haiku:** `claude-haiku-5-5`, `claude-haiku-4-5-20251001`
- **Sonnet:** `claude-sonnet-5-6`, `claude-sonnet-5-5`, `claude-sonnet-5`, `claude-sonnet-4-6`
- **Opus:** `claude-opus-5-6`, `claude-opus-5-5`, `claude-opus-5`, `claude-opus-4-8`, `claude-opus-4-7`, `claude-opus-4-6`, `claude-opus-4-5-20251101`
- **Fable:** `claude-fable-5-2`, `claude-fable-5-1`, `claude-fable-5`
- **Mythos:** `claude-mythos-5-2`, `claude-mythos-5-1`, `claude-mythos-5`, `claude-mythos-preview`

Copy the IDs exactly. Two of them carry a date suffix: `claude-haiku-4-5-20251001` and `claude-opus-4-5-20251101`.